**`.catch` handler on a `prompt.submit` hook (Claude Code mods)**

A `.catch` handler is what a Claude Code mod adds to a `prompt.submit` hook so that a failure in the hook can still stop the prompt. A hook is an event handler, and `prompt.submit` is the event for a submitted prompt. Without the `.catch` handler, a hook that throws or times out before it calls `next` (the function that passes the event along) is skipped by Claude Code, and the prompt goes through.